An operations analyst at a catering company is writing a short internal guide to the add-ons that her colleagues use with Claude. For the document-signing one, she wants the exact list of tools it offers, with the names spelled correctly.

The DocuSeal plugin for Claude provides five tools, as shown in its Claude marketplace listing:

- `search_templates`
- `create_template`
- `send_documents`
- `search_documents`
- `load_template`

Three of the names refer to templates and two refer to documents. Alongside the list, the listing describes what DocuSeal does through Claude: searching existing templates by name, uploading new PDFs to create signable forms with auto-detected fields, sending documents to multiple signers via email, and searching signed or pending submissions by submitter name, email or template. The analyst can put the five names and that description in her guide's DocuSeal entry.